A strict tool call streamed from the Claude API may leave its content block open, with the input cut short. Two rules follow. Execute the tool only if the response's stop reason is `tool_use`. And leave any block that remained open out of your next request. These rules accompany another trait of strict tools: their input can arrive late, even with fine-grained (unbuffered) tool streaming on.